A platform developer at a retailer serves the Claude Desktop on third-party (3P) configuration from a small internal service, which the app uses as its bootstrap server. Staff using the company's LLM gateway see `no credential configured for provider "gateway"`, and the message also includes `bootstrap response failed validation`. He added `inferenceCredentialKind: "interactive"` to the managed profile, pushed it to devices, and nothing changed.

Nothing changed because a copy of that key in the managed profile has no effect when the app gets its configuration from a bootstrap server. The extra text `bootstrap response failed validation` identifies this case. He needs to return `inferenceCredentialKind: "interactive"` in the bootstrap server's response, and then quit and reopen Claude Desktop. A Claude apps gateway differs: it sets the connection keys in its response itself, so the fix there is upgrading the gateway or updating Claude Desktop.